The Morningstar Credit Analytics connector for Claude lets clients explore cross-asset coverage, according to Morningstar. The company describes that coverage as "including funds, equities, and beyond." Morningstar adds that it is enhanced by forward-looking insights, and that these come from the company's global analyst teams.